A nonprofit's Python script should show Claude costs by funding program, using labels that staff put on projects. Every row shows no label at all.

The labels are project tags, reported through the Usage and Cost Analytics API (beta, header `analytics-usage-cost-2026-08-24`). Two causes are worth checking.

First, the `tags` field is `null` on every row unless the request groups by a tag. Python shows this as `None`, Ruby and Go as `nil`, and Java as `Optional.empty()`. In C# and Go, the field is named `Tags`. Grouping by the program tag addresses this cause.

Second, the script may read the value with a different spelling of the tag key. The code must use the key as it's stored, which is the spelling that rows show. Printing one row reveals it, and the developer can copy that spelling into the lookup.